# Questions from a long-running Claude Code session

**I told Claude to keep going until the build passes. How do I check what it is aiming for?**
If you set it with `/goal <condition>`, Claude Code keeps Claude working across turns until that condition is met or the goal clears for another reason. Send `/goal` with no argument to see the current goal. The same bare command can also show the most recently met goal.

**The goal no longer makes sense. Can I end it?**
Yes. Any of these removes an active goal early:

```
/goal clear
/goal stop
/goal off
/goal reset
/goal none
/goal cancel
```

**Which agents can Claude message from this session?**
Run `/list-agents` or its other name, `/peers`. The output covers subagents, agent team teammates, and other Claude Code sessions, and gives the name to use for each. The command exists only in sessions where cross-session messaging is enabled. You need v2.1.239 or later to see teammate rows and the first line, which shows this session's own name.

**Memory usage has grown high. What should I capture?**
Type `/heapdump` in full, because the `/` command menu hides it. It accepts an optional `--with-text` flag. The command saves a JavaScript heap snapshot and a memory breakdown in `~/Desktop`, or in your home directory when that folder doesn't exist.

**Which file goes in the bug report?**
Only the `-diagnostics.json` file. Do not share the `.heapsnapshot`, which can hold your full conversation and credentials.